Priya builds software for a chain of bike repair shops. Her booking, parts and scheduling agents need to react when something changes, such as a part arriving, and she would rather pass them tidy, structured notices than have them hold a free-form conversation.

Anthropic's "Building Effective AI Agents" guide describes a matching pattern, event-driven coordination. It is a collaborative multi-agent pattern, meaning that agents work as peers without a central controller. Events serve as the shared language among the agents. Each event acts as a structured update that enables agents to do three things: interpret instructions, share context and coordinate tasks. In Priya's shop system, the arrival of a part would be expressed as an event, and the agents would use that update to coordinate the work that follows.